# Release Briefing: Updating an iOS App Built on the Zoom Meeting SDK

**Subject:** what the Meeting SDK iOS preflight runbook, in the partner-built Zoom plugin for Claude, asks a team to confirm ahead of a release.

**Names.** The runbook warns that SDK and API names can drift by version. Current names should be validated against the docs or the raw docs before the release goes out.

**Versions.** Quarterly version enforcement windows are to be re-checked before release updates.

**Interface.** The advice is to use the default/full UI first. A custom UI follows only after join/start has become stable.

**Events and state.** Changes in meeting or session state should be correlated with who the participant is and what role they hold. Reconnects and waiting-room transitions each need explicit handling. Callback, promise and event handlers should stay idempotent, so that a repeated call does not cause a duplicate action.

**Teardown.** The app should leave the meeting and release SDK resources cleanly, and it should remove its listeners and subscriptions when a component or the app is torn down.

**Where these items sit.** The runbook begins with the integration surface, then covers required credentials, lifecycle order and event/state handling. Cleanup and upgrade posture is the fifth check. Quick probes, a fast decision tree and source checkpoints make up the sixth, seventh and eighth. The UI advice belongs to the first check, the handler rules to the fourth, and teardown and version windows to the fifth.